During code review at a security software vendor, a colleague flags what looks like a truncated string. The sales-report generator hands Claude the opening of its own answer, and that opening breaks off halfway through an XML tag.

The string is valid as written. Text placed at the start of Claude's `Assistant` turn is a prefill, and a prefill can end in the middle of a tag:

```xml
<report>
    <summary>
        <metric name=
```

Claude picks up at that exact point. In this sales-report example the reply starts with the attribute value and carries on through the closing `</report>` tag. Its first line is:

```xml
"total_revenue">$842,567.00</metric>
```

The reviewer's better question is which model the code calls, because prefilling is unavailable on Claude 4.6 and later models and on Claude Mythos Preview. There, system prompt instructions or, where supported, structured outputs take its place.